After a hard morning of design work, a mobile developer has spent two hours renaming fields and asking what already-open functions do, still on the most powerful option she picked earlier.

In Claude Code, she can drop down to a smaller Claude model. Lydia Hallie's July 7, 2026 article recommends a smaller model for routine work and gives three examples: edits that can be described precisely, mechanical changes, and questions about code that is already in context. Her reasoning is that there's no reason to pay for capability the task doesn't need.

Hallie covers this exact situation. If someone is on the larger model and the work has been routine for a while, dropping down will increase speed and typically reduce cost without affecting the quality of the output.